Holding the more restricted developer role doesn't shrink the set of keys that a Claude Platform member can make in their workspace. A Workspace Limited Developer can create the same two key types as a Workspace Developer or a Workspace Admin. The Claude Code workspace, which Anthropic creates automatically to keep Claude Code traffic separate, falls outside this rule. In any other workspace where they hold one of those roles, the two types are personal keys and legacy workspace keys.